**Q: How do I rein in HTML page publishing to SharePoint without killing file saves? Local M365 connector, Claude Desktop.**

Use `toolPolicy` in the connector's entry. In Claude Desktop 19.9903.0 or later, Claude publishes pages by saving files with `sharepoint_upload_file` or `sharepoint_update_file`. To have Claude ask first, set both to `"ask"`:

```json
{
  "toolPolicy": {
    "sharepoint_upload_file": "ask",
    "sharepoint_update_file": "ask"
  }
}
```

To stop publishing while Claude keeps saving files, block a different tool:

```json
{
  "toolPolicy": {
    "sharepoint_get_lists": "blocked"
  }
}
```

The second option has a cost: blocking `sharepoint_get_lists` also takes away the SharePoint list tools.